A home-renovation planner holds each customer's project in message threads on the Claude API. After a refusal, its code sent a continue request with the credit token attached and got no credit. A later attempt timed out, and resending the token failed too.

Fallback credit (beta) follows special rules with message threads. A refused request there returns a single-use token, and a continue request can't redeem it. The retry has to be a request that creates a thread or one that uses no thread, and it must contain the whole conversation along with the `system` and `tools` in effect.

The timeout explains the second failure. A failure of that kind can use up the token without saying so. Reusing a spent token gives a 400 error or the reason `expired`, and redemption is then no longer possible.